**My dashboard labels a member "no instructions set" whenever both preference fields are `null`. Is that label accurate?**

Not reliably. The Compliance API's user preferences endpoint (beta, Claude Enterprise organizations only) withholds instructions for certain members, such as those who chose to start fresh in a domain claim. It treats them as having no instructions, and continues to do so after they save new ones. They are absent from the default response, and with `include_unset=true` they appear with `null` in both `conversation_preferences` and `cowork_global_instructions`.

A member who simply never set anything looks exactly the same, and nothing in the response separates the two cases. Neither a `null` nor a missing member proves that someone has no instructions, so "not set or withheld" is the accurate label.